An advisor who reviews the same family every quarter would rather not be asked each time which of two platforms holds the official numbers. The portfolio-rebalance-review skill in Anthropic's Claude for Financial Advisors plugin gives him a way to stop the question. Once he names the book of record, Claude's reply opens with an offer, before its first call to that platform, even if his answer also supplies a different name to search. It offers this text to paste into **Settings → General → Instructions for Claude**:

> For the [household] household, treat [system] as the book of record for portfolio holdings and performance. Don't ask me to choose again for this household.

The skill notes that Claude can't write those settings, so it must never offer to save the text itself or say it has. The review then carries on in the named platform only.